A crossword publisher's helper agent delivered its finished puzzle but mentioned that it couldn't remove the old draft grids. The developer searched the session's main feed for the failed attempt and found nothing, not even an approval request.

That silence matches how Claude Managed Agents (beta) handles denials in a multiagent session. With the `auto` tool permission, the server can deny a subagent's tool call by itself. A denied call is not cross-posted to the primary thread. Cross-posting covers requests that need the client, namely calls paused for approval (`always_ask`, or `auto` with no determination) and custom tool calls.

To see what was refused, read the subagent's own thread stream, the only place holding both the call's event and its error tool result. The denial doesn't stop the subagent. It keeps running, which explains why the puzzle still arrived.